Before recommending a plugin to his department, a legal operations manager wants an inventory of what comes with it. He is looking at Legal Builder Hub, the Claude marketplace plugin for finding, evaluating, and installing community legal skills.

Its listing names seven components under "What's included". The cold-start-interview recommends and installs a starter pack, and customize adjusts the user's profile afterward. For discovery, registry-browser searches watched registries, and related-skills-surfacer suggests skills based on recent activity in other plugins. For upkeep, auto-updater checks installed skills for updates, registry-sync periodically checks watched registries for new and updated skills, and disable turns off a hub-installed skill without removing its files. That list gives him setup, discovery, and maintenance tasks to describe to his team.